Someone who wants to run Spotify advertising by describing tasks in plain language can find a plugin for that purpose in the Claude marketplace. In conversation, the user can build campaigns, set up ad sets and ads, pull reports and take care of OAuth. The plugin's stated scope also reaches audiences, measurement, account access and assets. Its name is Spotify Ads API, and its listing page is claude.com/marketplace/plugins/spotify-ads-api.